**From a suggestion to trying the skill**

A user deciding whether a suggested community skill is worth trying is given four things: what the skill is called, which registry lists it, its description, and a command to run. The command is:

```
/legal-builder-hub:skill-installer [name]
```

Here `[name]` stands for the suggested skill's name. This short message appears only on a strong match with the user's task, and it is the output format of related-skills-surfacer, a skill in the legal-builder-hub plugin of Anthropic's claude-for-legal repository.